**I'm new to being an Owner on our Claude Team plan. What has to happen before my teammates can use Microsoft 365 in Claude?**

Two approvals, in order. On Claude Team and Enterprise plans, the Microsoft 365 connector is gated at the organization level:

1. An Owner explicitly enables it in Claude at Organization settings > Connectors > Browse connectors > Add "Microsoft 365". Until this is done, team members have no access.
2. After that, a Microsoft Entra Global Administrator completes individual authentication and grants consent on behalf of the whole organization.

Your step alone isn't enough. No team member can connect until the Global Administrator has also granted consent.